# Troubleshooting: when dividing work with AI goes poorly

Delegation, a competency taught in Claude Academy's AI Fluency Framework Foundations course, is the practice of deciding what work stays with you, what is shared with AI and what AI handles alone. The entries below match common difficulties to the part of Delegation worth checking.

**You brought in AI but can't say what you want from it.** Look at Problem Awareness, which is a clear grasp of your goals and of the work it takes to meet them. The framework places this understanding before AI gets involved, so step back and define the goal first.

**You assigned a job without knowing whether the system suits it.** The gap is in Platform Awareness, meaning knowledge of what different AI systems can do. It covers limitations alongside capabilities.

**You know your field well, or you know AI well, but not both.** Effective Delegation needs the two together: domain expertise, which is expertise in your own field, and an understanding of AI capabilities. The framework treats effective Delegation as essential for working effectively and efficiently with AI systems.

**Your planning session with Claude was a list of statements.** When you discuss a delegation plan, the course advises an actual back-and-forth chat. You and the AI may each spot something the other has missed.

**You are trying to hand over every step.** Automating everything is not the aim of Delegation. The aim is the most effective human-AI partnership for the task or goal in front of you.